**Auto mode in a very long conversation**

A game developer works in Claude Code's auto mode for hours. On an older version, once the conversation got very long, every tool call began prompting him or failing. He has also pinned his Sonnet model to Claude Sonnet 5.5 and wonders whether the safety check follows that pin.

Claude Code 2.1.288 changed both behaviors. When a conversation grows too long for the client-side safety classifier to review, it is now compacted instead of prompting for, or failing, every tool call.

As for the pin, the client-side auto mode classifier now ignores an `ANTHROPIC_DEFAULT_SONNET_MODEL` value that names Claude Sonnet 5.5 or Opus 5.5, and it uses Claude Sonnet 5 instead. His pin names Sonnet 5.5, so on 2.1.288 his classifier runs on Claude Sonnet 5.